The 1-hour cache write is the most expensive input-side rate for Claude Opus 4.7, at $10 per million tokens (MTok), double the base input price of $5 / MTok. The 5-minute cache write costs $6.25 / MTok, which is also above base. A cache read goes the other way, costing $0.50 / MTok, or 10% of base input. These prompt caching prices are for Claude Opus 4.7; the read percentage differs on some other Claude models.